The training officer at a hotel group with resorts on several islands wants front-desk staff to practice guest replies with an AI assistant. Her spreadsheet has a row for each property and a column headed "works here?", still filled with question marks.

She can complete that column from the list of places where Claude is accessible. In the Caribbean, the list covers Antigua and Barbuda, the Bahamas, Barbados, Dominica, the Dominican Republic, Grenada, Haiti, Jamaica, Saint Kitts and Nevis, Saint Lucia, Saint Vincent and the Grenadines, and Trinidad and Tobago. Dominica and the Dominican Republic are separate entries, and both are supported. She matches each resort's country against these names, and for any island not among them she checks the Claude Help Center article "Where can I access Claude?", which carries the full list of locations.